**Plugin stopped following the marketplace default**

*I set a Claude Enterprise plugin's org-wide preference to the same value its marketplace already had, thinking it was harmless. Later we changed the marketplace default and this plugin ignored it. Why?*

In the Plugins API, writing an installation setting for the `organization` target ends inheritance, even when the value matches the default. The plugin now holds a setting of its own, `organization_installation_preference_inherited` turns `false`, and later changes to the marketplace default pass it by.

To restore inheritance, remove the organization-wide setting with a key that has `write:plugins`:

```
DELETE /v1/organizations/plugins/{plugin_id}/installation_settings/organization
```

The flag becomes `true` again, and the plugin follows the default from then on. Settings you made for individual groups stay as they were.